**One edit, two behaviors: how status decides what saving does**

The Claude Console treats the same edit to a Linked billing app differently depending on the app's status. Linked billing is the Claude Platform OAuth beta feature through which customers link their organizations to an app. The name, logo, and homepage are on the **Appearance** tab, and redirect URIs are on the **Settings** tab. The comparison below covers organizations whose apps are reviewed; with invoiced billing, no change starts a review.

| | **Active** app | **Testing**, **In review**, or **Not approved** |
| --- | --- | --- |
| Name, homepage, redirect URIs | **Save changes** opens a dialog box first; **Save and send** saves and submits | **Save changes** saves with no confirmation |
| Logo | Upload or remove, then **Send to review**; canceling changes nothing | Saves on upload or removal |
| Status afterward | **In review** | Unchanged |

The right-hand column includes a live app whose earlier change is still in review. An edit made during a review replaces what Anthropic is examining with the app as edited, so a casual logo upload alters the submission immediately.

Unproven domains are also handled differently. For an **Active** app, the dialog box may show **Prove your domain**, and each domain it names is proven in turn: add the DNS TXT record, click **Check**, wait for **Proven**, and move on with **Next domain** or **Continue**. An app in **Testing** isn't checked until it's published. An app that's **In review** gets no such prompt. Its homepage and every redirect URI that isn't local must already be on the organization's proven domains, or the Console refuses the change. A move to an unproven domain has to wait for the review to end.